A telemetry destination URL can look shortened in the Claude Compliance API Activity Feed, appearing as `https://collector.example.com` with nothing beyond scheme, host, and port (when there is one). This is the behavior introduced on December 16, 2026 for two activities, `platform_telemetry_destination_created` and `platform_telemetry_destination_updated`. Older entries still hold complete URLs, so a reader of the feed can encounter both forms.